**Real-time prompt injection classifiers**

Anthropic's real-time classifiers are probes that scan content entering Claude's context window and flag potential prompt injection attempts. They detect adversarial commands across multiple modalities, such as text hidden in page content, instructions embedded in images, and deceptive UI elements designed to trick the agent. When the probes identify an attack, they adjust Claude's behavior. Anthropic describes them in its May 2026 article "Best practices for computer and browser use with Claude," which addresses the Claude 4.6 family and Claude Opus 4.7.